**When I set up a new memory store, do I pass in the initial documents, or just a label of some kind?**

Creating the store describes the container. In Claude Managed Agents, CreateMemoryStore (`POST /v1/memory_stores`) takes three fields: `name`, `description` and `metadata`. The result is a workspace-scoped store that persists across sessions.

The documents are a separate step. Each one is a memory, a text document of up to 100KB, and you create it at a `path` with CreateMemory (`POST /v1/memory_stores/{memory_store_id}/memories`) once the store exists.

Both calls are in beta and need `anthropic-beta: agent-memory-2026-07-22`. The Python and TypeScript SDKs set that header for `client.beta.memory_stores.*` calls. On raw HTTP, send it without `managed-agents-2026-04-01`, because the two together return a 400.